Claude Tag treats control of a Slack thread as shared: replying in a thread that someone else started is how work moves. A teammate can redirect the approach, supply something the requester didn't know, or pick up the result and carry it forward. Claude is most useful where the team can see the work, steer it and build on it, which makes a first draft posted in the thread more useful than a polished version sitting in a direct message (DM).